**Q: If my CLI prints one of those plugin hint tags while Claude Code runs it, won't the model read it and get confused by the extra line?**

The model doesn't see it. When your CLI writes a `<claude-code-hint />` tag (the one-line marker on stderr that recommends a plugin from an official Anthropic marketplace), Claude Code strips that line from Bash and PowerShell tool output before passing the output to the model. It then shows the user a one-time plugin install prompt, as long as the session qualifies for one.

Removal doesn't depend on Claude Code understanding the values. A line whose `v` (protocol version) or `type` (hint kind) is unrecognized is still taken out of the output. The tag does need a line to itself, because Claude Code ignores one embedded mid-line.